Nadia coordinates events for a conference company. Her admin says that the venue-booking tool server was connected to Claude this morning. Nadia wants to check room availability and wonders whether she has to switch something on first.

She doesn't. Once an MCP server is connected in Claude Tag, Claude can use the server's tools in new threads wherever the connector applies. New threads pick up a custom connector on their own.

Two conditions matter. The thread should be a new one, so Nadia starts a fresh thread instead of continuing yesterday's conversation. The channel must also be one where the connector applies. A server added from the **Claude's connectors** tab is on in every workspace and channel unless its host was already listed there, but an admin may have given it narrower reach, such as one workspace or channel.